Needing `max_uses`, `max_tokens` or caching options on an advisor model, the model that guides an executor during generation, decides which API to build on. Claude Managed Agents supports an advisor but offers none of the three. The Messages API offers all of them, on a tool that the developer adds to the request's `tools` together with the advisor model. Trimmed to its type and model, such an entry reads:

```json
{"type": "advisor_20260301", "model": "claude-sonnet-5-6"}
```

That is the beta advisor tool, type `advisor_20260301`.